**Q: Which External Storage is allowed for safeguards data after a policy change? I need the IDs.**

Fetch the `org_workspace_policy_updated` activity from the Compliance API endpoint `GET /v1/compliance/activities` and check `safeguards_storage`. When its `type` is `required_specific`, the optional `external_storage_ids` array gives the tagged IDs, in order, of the External Storage that a Workspace may use for safeguards data.

```json
{
  "type": "required_specific",
  "external_storage_ids": ["<tagged storage ID>"]
}
```

The array covers only External Storage that is not bound to a user profile. A Workspace that retains inference data may also meet the `required_specific` rule with storage bound to its user profile, and that storage won't be listed. The `optional` and `required_any` types have no such array.